**When `classifier_verdict` appears on a Cowork `tool_decision` event**

`classifier_verdict` is present in two situations: the Auto mode classifier decides a tool call, or Cowork denies the call because the classifier gives no verdict. Cowork shows Auto mode as **Automatically approve**. An event with this attribute reports its decision `source` as `"config"`. Some Auto mode calls have no `classifier_verdict`. Claude Desktop 3.1623.0 and later send the attribute on the `tool_decision` event, part of Cowork's OpenTelemetry monitoring for Team and Enterprise plans.